Model IDs on Claude Platform on AWS are the bare first-party strings, such as `claude-opus-5-6` and `claude-sonnet-5-6`. The service is operated by Anthropic and reached through AWS infrastructure, and its requests carry no provider prefix on the model name. Do not add `anthropic.` at the front, because that prefix belongs to Amazon Bedrock, a separate service run by AWS. A Python request names the model like this:

```python
from anthropic import AnthropicAWS

client = AnthropicAWS()  # region + workspace_id from env
client.messages.create(
    model="claude-sonnet-5-6",
    max_tokens=1024,
    messages=[{"role": "user", "content": "Summarize this changelog."}],
)
```